The Revenue Recognition template in the sox-testing skill, part of the finance plugin in Anthropic's knowledge-work-plugins repository, lists five test steps for SOX testing of revenue controls. They are: verify sales order approval and authorization; confirm delivery/performance evidence; test revenue recognition timing against contract terms; verify pricing accuracy to the contract or price list; and test credit memo approval and validity. Claude provides this pre-built template at step 5 of the skill's workflow when the control area is revenue. The skill assists with SOX workflows without giving audit or legal advice, so qualified financial professionals should review its workpapers.